`GET /report/meetings/{meetingId}` is the Zoom Meetings API endpoint for meeting detail reports, with the operation ID `reportMeetingDetails`. Four subpaths beneath it return narrower reports on the same meeting: participants, polls, Q&A and survey. The Meetings reference of the Zoom plugin for Claude, kept in anthropics/knowledge-work-plugins, lists all five under the Reports tag, relative to `https://api.zoom.us/v2`.

```text
GET /report/meetings/{meetingId}               reportMeetingDetails
GET /report/meetings/{meetingId}/participants  reportMeetingParticipants
GET /report/meetings/{meetingId}/polls         reportMeetingPolls
GET /report/meetings/{meetingId}/qa            reportMeetingQA
GET /report/meetings/{meetingId}/survey        reportMeetingSurvey
```